**Q: I always thought of MCP Roots as harmless metadata, just a hint about which folders to work in. Is there really a security angle to dropping it?**

There is one. Roots does give servers informational guidance about which directories or files to operate on, but doing so exposes information about the client's filesystem to those servers. SEP-2577 (created 2026-04-14), the Model Context Protocol proposal that deprecates Roots along with Sampling and Logging, notes that a server could use root information to attempt directory traversal or to access files outside the intended boundaries. Removing Roots (`roots/list` and `notifications/roots/list_changed`) reduces that risk.